A repository whose HEAD has moved since a Claude Security scan ran cannot have that scan resumed until HEAD is the scanned commit again. Claude tells the user the current commit and the scanned one and stops; when `votes.json` is in the run's `runDir`, it also says the findings verified so far are kept meanwhile. A git failure or a refusal by Claude Code also ends the attempt: Claude reports it and explains that `/claude-security continue the scan` will work once git can read the repository or once the user permits the command. The plugin's `continue-scan.md` recipe sets these outcomes.